An IT administrator at a property management firm keeps an internal wiki page listing the AI models staff use. Three teams have picked three different ones, Claude Haiku 5.5, Claude Sonnet 5.5 and Claude Opus 5.5, and a manager has asked whether one team is working with older knowledge than the others.

None of them is. All three 5.5 models were trained on data up until June 2026, so they have an identical knowledge cutoff, which is the date at which a model's training data stops. The administrator can write a single line for all three teams: training data through June 2026. She should add the same warning for each, that Claude Haiku 5.5, Claude Sonnet 5.5 and Claude Opus 5.5 may not be aware of events after June 2026 and may not have accurate information about them.